**DeleteFile (Claude Files API)**

DeleteFile removes one file from the Claude Files API. The request uses the `DELETE` method and puts the file's ID in the path:

```
DELETE /v1/files/{file_id}
```

GetFile shares this path but uses `GET` and returns metadata, so the HTTP method is what separates reading from removing. DeleteFile needs the `anthropic-version` header and an API key like any endpoint, and no beta header, because the Files API is out of beta.